AI Fluency for students is a course on Claude Academy. It helps students build AI fluency skills for learning, career planning, and academic success, and it does so through responsible collaboration with AI. The course is listed as taking 3 hours, and it includes 1 quiz.